A customer should receive the most conservative, cautious version of an answer for as long as the sources behind it disagree. Beyond that, Claude is instructed to state the disagreement outright, work out which side is more recent or more authoritative, lay out both views in context, and suggest a way to settle the discrepancy. This is the Handling Contradictions procedure of the `/customer-research` skill, part of the customer-support plugin in Anthropic's knowledge-work-plugins repository.